`learning-commons-kg.md` is a reference file in the k12-check-for-understanding skill, which is published in the GitHub repository anthropics/k12-teacher-skills and builds a 1–3 item formative check for a math standard. The file sets out the sequence of calls that Claude makes to the Learning Commons Knowledge Graph during the skill's Step 2. It applies only when the Learning Commons Knowledge Graph connector is available. Without the connector, the skill follows the not-connected branch described in its SKILL.md.